Claude Desktop on third-party (3P) is the deployment mode of Claude Desktop that routes inference through a provider the organization configures. It is designed for organizations whose security, regulatory, or contractual requirements prevent them from sending data through Anthropic's first-party products, meaning claude.ai or the Claude API. For an organization that can use those first-party products directly, standard Claude Desktop on a Team or Enterprise plan is simpler to deploy, and new features are released there more quickly than on 3P.